# How to set up the message loop for todo tracking in the Python Agent SDK

These steps build the loop that feeds Claude's todo tool calls to your own handlers.

1. Import `query`, `ClaudeAgentOptions`, `AssistantMessage`, `UserMessage`, `ToolUseBlock` and `ToolResultBlock` from `claude_agent_sdk`, along with `asyncio`.
2. Turn on the task-tracking tools (`TaskCreate`, `TaskUpdate` and their siblings). In Claude Code v2.1.268 and later, only Claude Opus 4.7, Claude Sonnet 4.6, Claude Haiku 4.5 and earlier models get them by default. Setting `CLAUDE_CODE_ENABLE_TODO_TOOLS` to `"1"` in `env` opts in a session on any other model. Python merges `env` on top of the inherited environment.
3. Iterate the stream with `async for` and sort by message type. An `AssistantMessage` holds the calls as `ToolUseBlock` items. A `UserMessage` holds the results as `ToolResultBlock` items, and its `content` should be checked with `isinstance(message.content, list)` first.
4. Put the loop inside `try`/`except`. A single-shot `query()` yields an error result and then raises, for instance on reaching `max_turns`.
5. Start everything with `asyncio.run(main())`.

```python
import asyncio

from claude_agent_sdk import (
    query,
    ClaudeAgentOptions,
    AssistantMessage,
    UserMessage,
    ToolUseBlock,
    ToolResultBlock,
)


async def main():
    prompt = "Build a complete authentication system with todos"
    try:
        async for message in query(
            prompt=prompt,
            options=ClaudeAgentOptions(
                max_turns=20,
                permission_mode="acceptEdits",
                env={"CLAUDE_CODE_ENABLE_TODO_TOOLS": "1"},
            ),
        ):
            if isinstance(message, AssistantMessage):
                for block in message.content:
                    if isinstance(block, ToolUseBlock):
                        print("call", block.name, block.id)
            if isinstance(message, UserMessage) and isinstance(message.content, list):
                for block in message.content:
                    if isinstance(block, ToolResultBlock):
                        print("result", block.tool_use_id)
    except Exception as error:
        print(f"Session ended with an error: {error}")


asyncio.run(main())
```

Replace the first two `print` calls with handlers that record tasks and apply status changes.